**I assumed `claude -p --init` was a complete command, since all I care about is firing my Setup hook. Do I really have to give it a prompt?**

In most cases, yes. The `-p` flag puts Claude Code in non-interactive mode, and starting or continuing a conversation that way requires a prompt, either as an argument or piped on stdin:

```bash
claude -p --init "your prompt"
echo "your prompt" | claude -p --init
```

There are two exceptions. You can skip the prompt when a `SessionStart` hook supplies `initialUserMessage`, a string used as the first user message, or when you resume a session with a deferred tool call. If you want the hooks with no conversation at all, `claude --init-only` runs them and exits.